**"How do you want to sign in?" on Free, Pro, Max, and Ultra**

On the Free, Pro, Max, and Ultra plans, the **How do you want to sign in?** dialog box for MCP connectors with the beta Claude sign-in option shows up at two moments. The first is when the person adds the connector. The second is when they retry a first sign-in that they didn't finish. This applies on claude.ai and in Claude Desktop; the Claude mobile apps don't display the dialog box.